**Q: A colleague's sample uses `EnvironmentUrl` with the C# Foundry client. I figured it had been there from the very first release, yet my old project doesn't seem to have it. Am I wrong?**

`EnvironmentUrl` wasn't part of the first release. It was added to the client in version 0.3.0 of `Anthropic.Foundry`, the Foundry package of the Anthropic C# SDK, on 2026-01-06. The two earlier versions, 0.1.0 (2025-12-01) and 0.2.0 (2025-12-10), came before that addition, which would explain the gap if your project is pinned to either one. Updating the package reference to 0.3.0 is the smallest upgrade that includes `EnvironmentUrl`.